# Questions a sales manager might ask about Claude

**What does Anthropic say managers gain?**
On its Claude for sales page, headlined "More pipeline, less prep work," Anthropic says managers get a forecast they can defend. Reps, it says, get time back every week for customers and closing deals, because Claude takes on the tedious work behind each deal.

**How does Claude review a pipeline?**
The command is:

```
/sales:pipeline-review
```

It gathers the team's open opportunities, the deals still in progress. Among them it flags deals that have stalled, stage-age outliers, and deals with missing next steps.

**What does the forecast contain?**
A second command handles it:

```
/sales:forecast
```

The output gives a best case, a likely case and a worst case. It also attaches one action per at-risk deal. According to Anthropic, the forecast comes in the format leadership expects, ready for the forecast call.

**Has a revenue leader commented on pipeline review?**
Alexa Vignone, a President and Chief Revenue Officer, did so in a testimonial about Salesforce in Claude, a beta offering. Vignone said sellers "can start the day with the pipeline review already done and the account history already there," and that the time goes straight back into customer conversations.

**What about new reps?**
David Eckstein, a Chief Financial Officer, addressed that in another testimonial about Salesforce in Claude. He said that as his company's sales team grows, every new rep starts with a full picture of the law firms it serves. He also said its sellers turn live data into meeting briefings "in seconds instead of hours."